To try binder design on a public sample target before using one's own, a user needs a local copy of Anthropic's life sciences repository and a folder to work in. The repository `https://github.com/anthropics/life-sciences` is cloned to `~/life-sciences`, and the working folder is `~/binder-run`. From that folder, `sh ~/life-sciences/binder-gauntlet/sample/fetch-sample.sh` retrieves the sample target, and `cp ~/life-sciences/binder-gauntlet/TOOLS.md.example TOOLS.md` creates the tools file to be filled in. These steps belong to the quickstart for Binder Gauntlet, the Claude Code skill for designing and checking de novo miniprotein binders.